`_meta['anthropic/alwaysLoad']` is a field an MCP tool can set on itself, and Claude Code 2.1.285 (September 29, 2026) changed how a false value is treated. A tool that sets it to false stays deferred, meaning not loaded up front, even when its server is set to `alwaysLoad`. This holds for servers from `--mcp-config`, the Agent SDK, or a plugin.